**Can I ask Claude to narrate every tool step, or is it entirely up to the model?**

You can ask in the system prompt. To request a progress update, a short note on findings and next steps, ahead of each tool call, pass an instruction such as this to the Python SDK's `client.beta.messages.create`:

```python
system="Before each tool call, say what you found and what comes next.",
```

The prompt requests the notes, while a separate beta setting makes them visible: on the Messages API, set `thinking.display` to `"updates"` and send the `thinking-display-updates-2026-08-18` beta. Even with this prompt, a supported model such as Claude Opus 5.5 can skip an update or write a brief text block instead.